**Q: Claude reused its previous review after my push, but I'd really like a fresh pass. Can I force it?**

Yes, in either of two ways. Comment on the pull request:

```text
@claude review
```

Or click **Re-run** on the **Claude Code Review** check run.

Both get you a new review when Code Review, the managed service in which Claude reviews GitHub pull requests, has kept an earlier result after a push. You can recognize that situation from the check run's title: **Code review skipped — no new changes** or **Code review not repeated — earlier findings still open**. If you use the comment, post it as a top-level pull request comment.